**What `repository_url` accepts**

`repository_url` is the required JSON field that tells `POST /v1/organizations/plugin_marketplaces/validate_repository` which public GitHub repository to check. The endpoint belongs to the Plugins API, which only Claude Enterprise organizations can use. The value must match `https://github.com/{owner}/{repo}`, with or without a `.git` suffix. A `400` follows when the field is missing, runs past 2,048 characters, carries credentials, names another host, has a longer path such as `/tree/main`, or uses a port other than 443 or 80. A body that is not a JSON object, or that has a field besides `repository_url` and `ref`, also gets `400`.

```json
{"repository_url": "https://github.com/example-org/claude-plugins.git"}
```